**Installing Claude Code on Windows while still rejecting revoked certificates**

Browsers tolerate a revocation server they can't reach, yet they turn away any certificate known to be revoked. You can get that same behavior from curl when a Windows network blocks revocation lookups and the Claude Code install download fails as a result. An unreachable revocation server stops being fatal, and known-revoked certificates are rejected as before. The mode is called best-effort revocation checking, and curl's flag for it is `--ssl-revoke-best-effort`.